**We're pretty new to all this, and honestly I'd love to know what other finance shops are doing before we commit. Does the Claude Code webinar for financial services get into that?**

It does. The claude.com page for "Claude Code for Financial Services," an on-demand webinar with Boris Cherny, Head of Claude Code at Anthropic, says viewers will hear how other financial services teams are putting Claude Code and the Agent SDK into production. It adds that viewers will learn practical approaches they can apply to their own deployments. The list of learning points returns to the theme with this item: "Practical approaches other financial services engineering teams are using to accelerate development."